Prompt caching still applies when a tool is defined partway through a Claude API conversation, with two limits on where the marker goes. Choose a single spot, either the enclosing `tool_addition` block or the definition nested in it. Then confirm that a definition marked `defer_loading: true` is left without the marker, since a deferred definition never takes one. These are the placement rules for `cache_control` under the `inline-tools-2026-09-15` beta for tool changes by value.